**Q: Total beginner question: can Claude write a little program that calls my tools, instead of calling them one at a time?**

It can, and the Claude API feature is called programmatic tool calling, or PTC. With standard tool use, every call is a separate round trip: Claude calls a tool, reads the result, then decides on the next call. With PTC, Claude composes multiple calls into one script, writing code that invokes the tools as functions. Reading a profile, looking up orders and checking inventory can all become function calls in a single program. That script runs in the code execution container, the sandbox that Anthropic hosts for the server-side code execution tool.